**Q: I came across Functionize MCP in the Claude marketplace. What does it actually do?**

Functionize MCP is a plugin listed in the Claude marketplace on claude.com, and it does two things. First, it connects Claude to the hosted Functionize MCP server. Second, it bundles skills meant to help Claude drive that server well. According to the listing, those skills cover three areas: test authoring, session management, and agent-orchestration workflows. Adding the plugin therefore supplies the server connection and the accompanying skills in one package, and the listing page has an "Add to Claude" link for it.